**Always ask** is a setting a person can apply to a connector tool in Claude, and it affects scheduled tasks in Claude Cowork. A scheduled task that uses such a tool, or a tool for which the organization requires approval, may wait for the person's answer or finish without the tool. Check the connector tools a task needs before scheduling it. When the approval requirement comes from the organization, the person can't allow the tool for all scheduled runs.